Someone whose role can view spend by project can collect claude.ai project IDs for the project tag endpoints (beta) from the claude.ai interface. The result is limited to projects with spend in a selected period, reaching back at most 30 days, and it includes both classic projects and those in the new projects experience. The steps are to open Organization settings, go to the spend by project or tag page, group by project, choose Export CSV, and read the Project ID column.